Length and content of the user-facing progress updates from Claude Opus 4.8 can both be adjusted through the prompt. These updates are the interim messages the model sends the user during long agentic work. When they are not well-calibrated to your use case, do two things: describe explicitly what an update should look like, and provide examples. A research agent's prompt, for instance, could say that each update names what was found and what comes next, then show a sample.